The xTiles plugin for Claude has five task tools among the 24 tools on its Claude marketplace listing:

```
xtiles_create_tasks
xtiles_get_task
xtiles_list_tasks
xtiles_update_task
xtiles_delete_tasks
```

The names differ in number. The create, list and delete tools use the plural `tasks`, while the get and update tools use the singular `task`. The update tool and the delete tool are the only ones in the plugin's list that use those two verbs.